**Two ways around a failed `/sandbox` save in Claude Code**

Putting the `sandbox` keys in `~/.claude/settings.json` is one way to configure Bash sandboxing in Claude Code after the `/sandbox` command fails to write to `.claude/settings.local.json`. The alternative is to start Claude Code again from a folder where you have write access. Both options apply to the error `Sandbox settings not changed` when its stated reason is something other than invalid JSON. A reason beginning with `Invalid JSON syntax in settings file` is the exception, and it calls for repairing the JSON in `.claude/settings.local.json`.